A teammate's comment on a bitbucket.org or Azure DevOps pull request may go unaddressed by Claude, because on those two hosts Claude can skip comments from teammates. You have the option to allow them when the repository is a private one. This behavior applies when you prepare the pull request with the Claude Code command `/ship`.